**Q: We split our Entra setup into a client app and an API app, and I've registered the MCP server URL on the API app for our Claude connector. Does the client app need anything?**

Yes, check its permissions. When the OAuth client and the API are separate Microsoft Entra app registrations, the client registration needs an API permission for the scope that your API exposes, and that permission must be admin-consented. Confirm this as the last step of fixing the `AADSTS9010010` error, in which Entra rejects the `resource` value that Claude sends. The MCP server URL itself stays on the API registration as an Application ID URI, while the permission belongs to the client.